Picture a freight broker dialing the first company on her call sheet and saying, "I hear you're growing." The person on the other end has just closed a warehouse, and the conversation is over.

The lead-finder skill in Anthropic's Small Business plugin warns Claude against the invented buying signal that leads to calls like this. A buying signal is the reason a prospect is worth calling now, and it appears on the prospect list in a "Why now" field. The skill's bad example is:

```
Why now: Likely expanding based on industry trends
```

It calls that line "a guess wearing the costume of a fact." The harm follows from how owners use the field: they open the call with the signal. If it is wrong, the call ends immediately, and the owner stops trusting every row on the list.